**We resell to several customers and each brings an encryption key. How do I mark a key as belonging to one particular customer?**

Bind it to that customer's user profile when you call Create External Key (`POST /v1/organizations/external_keys`) in the Claude API. A user profile represents one of your customers and has an ID such as `uprof_01SDCCSbTxrXDpWc1phhtcfK`. Pass it in the body, and the response echoes the same value:

```json
"user_profile_id": "uprof_01SDCCSbTxrXDpWc1phhtcfK"
```

Get it right at creation. The binding can't be changed afterward, a profile can't be added to a key created without one, and a bound key attaches only to a Workspace with that same profile. Omit the field only for your organization's own key. If the profile is missing or inactive, the call fails with HTTP 400 and `user_profile_not_found`.